**Is signing up as an Enterprise Frontier Safeguards platform on Amazon Bedrock self-serve? I have AWS admin rights, so I assumed I could just apply.**

AWS admin rights aren't enough. To apply as an Enterprise Frontier Safeguards (EFS) platform, which is a company that serves Claude to its own customers through Bedrock, you need permission from your account teams at both Anthropic and AWS. Approval from only one of the two doesn't meet the prerequisite.

You also need access on the Anthropic side: an Anthropic organization, with the `ant` CLI signed in as an Organization Admin. Contact both account teams and arrange that Organization Admin sign-in before you start the application.